**Java SDK v3 for the Claude API: `ofAlwaysAllow(type)` is gone. How do I create the always-allow policy now?**

Build it with an empty builder. Java SDK v3 (API version 2026-10-21) fills in required one-value `type` fields automatically, which leaves some beta Managed Agents classes with no required fields. Such a class loses `of(type)`, and its unions lose the overload that accepted the enum, as happened to `ofAlwaysAllow(type)`.

```java
BetaManagedAgentsAlwaysAllowPolicy.builder().build();
```

Classes left with exactly one required field get a shortcut: a new factory method that takes that field. A text block, for example, can be created from its text alone:

```java
BetaManagedAgentsTextBlock.of("Hello Claude!");
```